Deleting a memory with AWS credentials means signing the request instead of sending a bearer token. curl's `--aws-sigv4` and `--user` options handle the signature, using `AWS_REGION`, `AWS_ACCESS_KEY_ID` and `AWS_SECRET_ACCESS_KEY`, while `AWS_SESSION_TOKEN` and `ANTHROPIC_AWS_WORKSPACE_ID` travel in headers. This is the form that the beta Delete a Memory call takes on Claude Platform on AWS:

```bash
curl https://aws-external-anthropic.$AWS_REGION.api.aws/v1/memory_stores/$MEMORY_STORE_ID/memories/$MEMORY_ID \
    -X DELETE \
    -H 'anthropic-version: 2026-10-21' \
    -H 'anthropic-beta: agent-memory-2026-07-22' \
    --aws-sigv4 "aws:amz:$AWS_REGION:aws-external-anthropic" \
    --user "$AWS_ACCESS_KEY_ID:$AWS_SECRET_ACCESS_KEY" \
    -H "x-amz-security-token: $AWS_SESSION_TOKEN" \
    -H "anthropic-workspace-id: $ANTHROPIC_AWS_WORKSPACE_ID"
```